Two middle school science teachers ask for lessons, and one receives Word files while the other receives online pages. Their department head wonders what keeps the content consistent when the format differs.

In Anthropic's `k12-lesson-plan-creation` skill, the common element is a single file called `lesson.json`. During Step 5a, after reading the content requirements in `references/output.md`, Claude reads `references/lesson-json.md` and writes one complete `lesson.json`. The skill calls it the lesson's common baseline, and every output path makes its documents from it, whether the result is Claude Docs and Design pages or Word documents. The file "fixes WHAT each document carries, not how a page looks." For any one lesson, then, content is settled in `lesson.json` before documents exist, and appearance is left to the rendering path that follows.